# How to let staff ask Claude about your AI use policy

Verified nonprofits get the Claude for Nonprofits plugin installed by default. It includes an AI use policy lookup skill, so a staff member can ask Claude "can I use Claude for this?" and get an answer drawn from the organization's own rules. These steps apply to Claude Team and Enterprise plans.

1. **Check the two prerequisites.** Skills and Cowork must both be turned on for the organization. Cowork is the mode in which someone hands Claude a whole task and Claude works through it across their files and connected tools.
2. **Save the signed policy** somewhere staff can already reach, such as a shared Drive folder or the intranet.
3. **Tell Claude where it is.** By default, Claude asks each person where the policy lives the first time they use the skill. An Owner can spare them that step by adding a line under Organization settings > Organization and access > Organization instructions, such as:

   > Our AI use policy is the document called AI use policy in the shared Policies folder

4. **Bring developers in.** If staff use Claude Code, have them sign in with the organization's account so that the policy reaches developers as well as chat users. IT can limit logins to the organization through Claude Code managed settings.
5. **Announce it several times.** Send a note on the day invitations go out, repeat the message at the next all-staff meeting, ask managers to raise it with their teams, and pin the policy where people already look. The note tells staff they can put questions to the policy owner (the person responsible for the policy) or ask Claude. Remove the ask-Claude line if the plugin isn't on for your organization.